**Q: I use Claude Code's sandbox. As I understand it, a command with a variable in front, like `FOO=bar python3 app.py`, always triggers a permission prompt. Correct?**

Not since Claude Code 2.1.292, released October 6, 2026, which improved sandbox auto-allow, the behavior that lets commands run without a prompt. After that release, an interpreter command with an environment variable prefix runs unprompted, for example:

```
FOO=bar python3 app.py
```

There is a condition. Strict sandbox mode has to be set, and it has to be set in user settings, managed settings, or settings passed with `--settings`. Those three are the places the improvement named. If you still see a prompt, check where strict sandbox mode is set and confirm your version with `claude --version`.